Consider a Claude Managed Agents agent whose stated job is to research a topic online, so it needs the web, yet it has no use for `bash`. Tools in the built-in toolset can be toggled separately, which allows exactly this mix. With the beta header `managed-agents-2026-04-01`, the `configs` array of the `agent_toolset_20260401` entry takes one object per tool, each with an `enabled` value, under the names `web_search`, `web_fetch` and `bash`. An open-ended job with no described need for the web would keep both web tools `false`.

```json
"configs": [
  { "name": "web_search", "enabled": true },
  { "name": "web_fetch", "enabled": true },
  { "name": "bash", "enabled": false }
]
```